**Verify your downloads before deleting a session**

Compare what you downloaded with what you expected before removing a session from a self-hosted Claude Managed Agents server. Outputs are deleted together with their session, and copying may still be in progress if no sync event has come. The check applies in one situation in particular: your wait for `session.files_synced`, the preview event that marks a turn's outputs as copied, ran until its time limit.